**`prompt_id`, `id`, `case_id` versus `latency_s`**

`prompt_id`, `id` and `case_id` are interchangeable spellings of the case identifier for the report adapter, the part of the `/claude-api hillclimb` report that reads eval results for a Claude-powered app. The adapter is also forgiving when `_state.json`, the loop's state file, has no `metrics` list: it infers the metrics from the union of all grade keys. Performance keys in `results.jsonl` are treated strictly. A key such as `latency_s` is read by its exact name only.